**Which Code with Claude session covers Hex, and what is it about?**

The Code with Claude session you want is titled "Do agents dream of data models", going by its page address on claude.com. It covers Hex's dreaming infrastructure. According to the session description, that infrastructure takes the interactions end users have with agents and transforms them into trusted, governed data context. The data team validates that context. So, as the description tells it, three parts are involved: end-user agent interactions go in, trusted and governed data context comes out, and the data team checks it.